**Sorting saved responses by what happened**

An operations analyst named Jonah keeps the raw JSON replies from his team's admin scripts in one log. To count how many people were taken out of the Anthropic organization last quarter, he has been matching on each script's filename, which breaks whenever someone renames a script.

The reply itself carries a steadier marker. The Claude API's Remove User endpoint (`DELETE /v1/organizations/users/{user_id}`, a beta organization endpoint) returns a `type` field that names the deleted object type. For Users, that value is always `"user_deleted"`. In Python, with each logged reply parsed into a dictionary, Jonah can filter on it:

```python
removed = [r["user_id"] for r in responses if r.get("type") == "user_deleted"]
```

The resulting list holds the `user_id` from every logged removal.